Safety takes a response outside the usual schema guarantee of Claude API structured outputs. Normally, a response that finishes as expected is valid and parseable against its JSON schema. If Claude refuses for safety reasons, that conformance may not hold, and a parser fed the output can receive something that does not fit. The way to recognize this situation is the response's stop reason, which reads `stop_reason: "refusal"`.